`AppendMessages` in Anthropic's Go SDK is not a take-over method. A take-over, in SDKs that have one, is where your code denies a tool call from the tool runner's loop by sending the assistant message and the tool results itself. The Go tool runner (beta) has no such mechanism, and calling `AppendMessages` does not stop the function that Claude requested. Approval logic in Go goes in the tool's handler.